**Where exported content goes in Claude Desktop on 3P**

Does Anthropic get a copy when Claude Desktop on third-party (3P) exports content to an organization's OpenTelemetry collector? It does not. The app delivers that content to the configured `otlpEndpoint` and nowhere else. The capability is called content capture, and it belongs to the export for your own collector. The inference path is a different matter that varies by provider: with Claude Platform on AWS, for instance, conversations themselves go to Anthropic.